**Q: Suppose I typo the `attributionProject` value in one Claude Code settings file, but a lower-priority file has the correct ID. It falls back to the good one, surely?**

It doesn't. When Claude Code picks a claude.ai Project for usage reports from settings files, it looks only at the highest-precedence file that sets `attributionProject`. If that value isn't a valid Project ID, Claude Code skips the lower-precedence files and goes straight to your organization's default, which an administrator sets with `attributionProjectPolicy` in managed settings.

So the correct ID in the lower file goes unused until you fix the typo. In an interactive session, a startup line that includes `ignored the invalid` names the bad value. This order applies outside cloud sessions, and both keys require Claude Code v2.1.305 or later.